# Confirming each piece of an uploaded plugin loaded

The upload succeeded, and Aisha, a recruiting lead, sees her hiring plugin on her claude.ai account. She is not sure its skills, its link to the applicant system and its agents are all actually working.

Each component of a Claude plugin gets its own check:

- **Skills:** she opens a chat and asks Claude which skills it has from plugins.
- **Connector:** she opens the plugin from https://claude.ai/customize/plugins/yours and adds or connects the bundled connector under **Connectors**. A remote MCP server works in chat and Cowork only after that step. On Team and Enterprise plans, an Owner adds the connector for the organization, and members connect with their own account.
- **Agents:** because her plugin has agents, she starts a Cowork task to confirm they load. Chat ignores agents outside the unified Claude experience that combines chat and Cowork.